**Early reachability audit**

The early reachability audit is the second stage of the attack surface analysis in the Claude Security plugin for Claude Code. It looks for sensitive code that an attacker can reach before login, or without the victim doing anything. Its output is a ranked inventory, which separates the code that must run early from the code that runs early by accident.